# Questions and answers: Git-related changes in Claude Desktop v20.24353.0

The Claude Desktop release of 2027-01-05, v20.24353.0, touched Git traffic, GitHub repositories and Git Bash.

**Which route does the app's own Git traffic take?**
Over HTTPS, the release sent it through the proxy that `egressProxyUrl` or `egressProxyPacUrl` names. The latter setting points to a proxy script, and sessions began using the proxy also when that script is slow to answer.

**What if the proxy can't carry one of our hosts?**
List the host in `NO_PROXY` in Claude Code's managed settings. Take care if no managed setting exists yet, since adding the first one can turn off other policies. In that case, follow "Add a key to Claude Code managed settings".

**Does Continue in cloud bring my local work along?**
For public repositories, it stopped doing so. Claude's starting point in the cloud became the content on GitHub, which leaves out uncommitted changes and unpushed commits. Push whatever Claude needs before you continue.

**Why would a Windows user need Git Bash?**
The release made Git Bash a requirement for Code hooks that are `.sh` files on Windows. Such a hook doesn't run without it. A `PreToolUse` hook, which runs ahead of a tool call, blocks that call in this situation.

**Is there anything to do before installing Git Bash?**
Yes, if any hooks are written for PowerShell. Set `shell` to `powershell` on them before the installation, because they can otherwise stop blocking.